**Something's off with a summarizer that has run steadily on `claude-opus-4-8` for a long while. The responses read slightly differently now. Did Anthropic swap the model?**

No swap took place: the weights behind a Claude model ID, `claude-opus-4-8` included, are fixed, and an updated model would ship under a new ID. When a previously stable ID begins to act differently, the most likely explanation is an update to the serving infrastructure, meaning the systems around the model such as the request router, safety classifiers and sampling logic. Those systems can change over time. Now and then such an update produces minor differences in the behavior you observe, even though both the ID you send and the Claude Opus 4.8 weights are what they were before.